**Comparison: Four Ways inbox-manager Reports Mail Below "Needs You"**

The inbox-manager skill in Anthropic's Small Business plugin summarizes an owner's email in a digest. Beneath the headline and the items that need the owner, four groups report the rest of the mail, each at its own level of detail.

| Group | What it holds | How it is written |
|---|---|---|
| Drafted and waiting | Replies drafted for the owner | Sender plus a one-line summary of the reply, grouped where similar |
| Handed off | Items passed to another skill | One line each, naming the receiving skill and what happens next |
| Covered by someone else | Threads a colleague already answered | One line each, with no draft written |
| Handled | Mail that was filed and archived | A single count with categories |

A handoff line has to be something the owner can act on, or the skill counts it as a dead end. It says where the item now sits and what the owner says to pick it up, for example "→ ap-processor — bill staged there; say 'process my bills' to review".

Handled is the most compressed group. It closes with a fixed suffix that tells the owner what "handled" means: "filed and archived — nothing needs you; ask to see any category."

Itemizing that group is one of four things the skill tells Claude to leave out of the digest. The other three are subject lines in bulk, which merely restate the problem, explanations of how the sorting worked, and confidence hedging on every item. When Claude was unsure about a particular item, the instruction is to say so on that item.